**Even at `low` effort, Claude Opus 5.5 rejects `thinking: {"type": "disabled"}`. Which level accepts it?**

None of them. Claude Opus 5.5 returns a 400 error for `thinking: {"type": "disabled"}` at every effort level. Adaptive thinking is always on for this model and can't be turned off.

What you can control is the amount. Effort, set with `output_config.effort`, is the primary control for how much Claude Opus 5.5 reasons and what a request costs. Remove the disabled setting and choose a lower level, as in this Python example:

```python
client = anthropic.Anthropic()

response = client.messages.create(
    model="claude-opus-5-5",
    max_tokens=4096,
    messages=[{"role": "user", "content": "Name three uses for a message queue"}],
    output_config={"effort": "low"},
)
```